A developer who wants to try sign-in on their own machine, delete an old return address, or reorder the list can do so on a live app that isn't under review, with no domain proof and no new review by Anthropic. The domain rules of Sign in with Claude (beta) exempt removing and reordering redirect URIs, along with adding one on `localhost`, `127.0.0.1`, or `[::1]`.